**Looking for the field that holds the instructions**

An escape-room company is defining a Claude Managed Agents agent that writes hints. The developer fills in the YAML block at the top of the agent file, then hunts for the place to paste several paragraphs of instructions.

In an agent file for `ant apply`, the command of Anthropic's `ant` CLI (2.18.0 or later) that syncs repo files to the Claude API, those paragraphs go below the closing `---`. The Markdown body is the system prompt. The YAML frontmatter, the block between the `---` lines, carries the agent config such as `name`, `model` and `tools`.

```markdown
---
# agents/hints.md
name: Hint Writer
model: claude-sonnet-5-6
---

You write hints that nudge players without revealing the solution.
```